Priya ran a small translation startup that wound down last month. She no longer needs API access and wants to close "her" Claude Console account, assuming that this only removes her own login while her two former colleagues carry on.

That assumption is wrong. In Claude Console, deleting the account means deleting the Console organization, the shared unit that she and her colleagues belong to as members. A Console Admin carries out the deletion from Console settings, on the Organization page at platform.claude.com/settings/organization. The result reaches every member of the organization, not only the Admin who clicks the button.

Priya is an Admin, so she is able to do it. If her colleagues still rely on the organization, deleting it would affect them as well, and they should be notified before she goes ahead.